The maintainer of a small open-source library receives a large proposed change from a contributor. He worries about two things before merging it: whether failures are dealt with properly, and whether the new code will slow things down.

Code review is one of the uses named in the listing for the Engineering plugin in the Claude plugin marketplace. The listing's example prompt covers exactly his two concerns:

```
Review this pull request and flag potential issues with error handling and performance
```

A pull request is a proposed set of code changes submitted for review before merging. The prompt identifies what to review and names the two kinds of problem to flag, error handling and performance. It asks for "potential issues", so the maintainer is requesting items to examine. The plugin is found at claude.com/marketplace/plugins/engineering, behind the "Add to Claude" link.